**Which tool accompanies Skills in the Cookbook's finance requests?**

*Question:* Skills are listed in `container`. What goes in `tools`?

*Answer:* The code execution tool goes there. In the Claude Cookbook notebook "Claude Skills for financial applications" (October 15, 2025), every Skills request includes it alongside the Skills themselves. The notebook's helper function, `create_skills_message`, declares it this way in the Anthropic Python SDK:

```python
tools=[{"type": "code_execution_20250825", "name": "code_execution"}]
```

Copy both values exactly: the `type` is `code_execution_20250825`, with underscores and no separators inside the date, and the `name` is `code_execution`. The beta string that the same request sends is spelled differently, `code-execution-2025-08-25`, with hyphens. It goes in the `betas` parameter of the beta call `client.beta.messages.create`, together with `files-api-2025-04-14` and `skills-2025-10-02`.